An indie label's royalty tool has Claude run code that merges streaming statements into one spreadsheet and then totals payouts per artist. On big quarters the answer gets interrupted, and after resuming, the merged spreadsheet is gone.

The code runs through the Claude API's code execution tool, and responses that use it include a `container`. On a long-running turn the API might pause and return `stop_reason: "pause_turn"`. A continuation request that lacks the container's ID runs in a new container, and files from earlier in the turn are lost.

When a paused response includes a `container`, the royalty tool should read its ID and send that ID back in the continuation request. The same request also carries the paused response unchanged as an `assistant` message and the same tools. The continued turn may pause again, and the same steps then apply.